Lucía's deployment agent should leave the sandbox only for shell commands that pass her own check, a function she wrote called `isCommandAuthorized`. In the TypeScript Agent SDK, that check goes in `canUseTool`, the handler that allows or denies tool calls. The model marks a request to run outside the sandbox with `dangerouslyDisableSandbox` in the tool input.

```typescript
import { query } from "@anthropic-ai/claude-agent-sdk";

for await (const message of query({
  prompt: "Deploy my application",
  options: {
    sandbox: { enabled: true, allowUnsandboxedCommands: true },
    permissionMode: "default",
    canUseTool: async (tool, input) => {
      if (tool === "Bash" && input.dangerouslyDisableSandbox) {
        if (isCommandAuthorized(input.command)) {
          return { behavior: "allow" as const, updatedInput: input };
        }
        return {
          behavior: "deny" as const,
          message: "Command not authorized for unsandboxed execution"
        };
      }
      return { behavior: "allow" as const, updatedInput: input };
    }
  }
})) {
  if ("result" in message) console.log(message.result);
}
```

The gate covers only requests the handler receives. Some skip it, such as commands approved by an allow rule like `Bash(curl *)`. Approved unsandboxed commands have full system access.